A terminal with a light background can end up showing a dark Claude Security scan view, because dark is the default. Adding `--light` corrects this, and `--dark` is the opposite choice. Without either flag, a light theme appears only if `COLORFGBG` names a light background. One exception applies: in 16-color or no-color mode the terminal's colors are used, so the two flags have no effect. These rules govern the theme of `claude-security --tui`.